**Q: Both tool search types end in `20251119`. Which is the current one, and do I have to keep that date in my config?**

Both are current. The tool search server tool on the Claude API offers two search algorithms that were released together, `tool_search_tool_regex_20251119` and `tool_search_tool_bm25_20251119`. They are variants, and neither supersedes the other, so your choice is between regex and BM25.

The date is optional for these two types. `tool_search_tool_regex` and `tool_search_tool_bm25` are accepted as undated aliases, and each resolves to the latest dated version of its variant. Write the full dated string when you want your config to name one exact version. The tool search tool needs no beta header.